**Q: `transfer_labels`, query side: how is it mapped, and with what training settings?**

The function, which is the complete pipeline in the scvi-tools skill's label transfer reference (bio-research plugin, Anthropic's knowledge-work-plugins repository), maps the unannotated query onto the trained reference scANVI model in two calls. `prepare_query_anndata` readies the query AnnData object against `scanvi_ref`, and `load_query_data` creates the query model from it. That query model then trains for at most 100 epochs, with weight decay set to 0.0 through `plan_kwargs`:

```python
scvi.model.SCANVI.prepare_query_anndata(adata_query, scanvi_ref)
scanvi_query = scvi.model.SCANVI.load_query_data(adata_query, scanvi_ref)
scanvi_query.train(max_epochs=100, plan_kwargs={"weight_decay": 0.0})
```